# Troubleshooting: a Messages API request returns 400 after switching to `claude-fable-5-2`

**Situation.** The only edit was the model ID, now `claude-fable-5-2` or `claude-mythos-5-2`, and requests that worked on the previous model fail with a 400 error.

Claude Fable 5.2 and Claude Mythos 5.2 follow the same request rules. The restrictions below match Claude Fable 5.1, so inspect the request body for each one.

| What the request contains | Result | Fix |
|---|---|---|
| `thinking: {type: "disabled"}` | 400 error | Remove it. Adaptive thinking, in which the model decides when and how much to think, is always on. |
| `thinking: {type: "enabled", budget_tokens: N}` (manual extended thinking) | 400 error | Remove it and control depth with the effort parameter. |
| A prefilled assistant message, meaning text you wrote as the start of the model's reply | 400 error | Put the instruction in the system prompt. |
| `temperature`, `top_p`, or `top_k` | Some values return a 400 error | Omit all three. |
| Tool choice `{type: "any"}` or `{type: "tool", name: "..."}` | 400 error | Use `{type: "auto"}`, the default, or `{type: "none"}`. |

A single request can contain several of these, so read the whole table before you retry.

**Finding the remaining call sites.** The `/claude-api` command can review a project and report problems while leaving the files untouched:

```text
/claude-api list what breaks moving to claude-fable-5-2. Don’t edit code.
```

When you want Claude to make the changes, ask for the migration itself:

```text
/claude-api migrate this project to claude-fable-5-2
```